A consultant who builds workflows for clients spends most of her hours connecting one step to the next, and large builds take a long time to pay off. She wants to know how much of that connecting work AI could take over.

Tines has reported one data point. Its Agents feature, which runs on Claude Sonnet, handles workflow logic during execution. Stephen O'Brien, who leads the Product team at Tines, said in Anthropic's case study: "Our Agents feature can reduce the time spent building workflows because the AI can do the plumbing on the fly when running." He then gave an example: "In one case study, a 120-step workflow was converted to a single-step agent, with comparable results. This corresponds to a 100x time-to-value improvement." The 100x figure is O'Brien's, and it comes from that one conversion.